A backend developer named Priya wants to understand how programs built around language models decide to call tools, and she wonders whether a small project she found is something she should add to her company's dependency list and build on as a library.

The project is `agents`, part of Claude Quickstarts, the GitHub repository anthropics/claude-quickstarts. It is a minimal educational implementation of LLM agents (agents driven by a large language model) using the Claude API. Its README answers her second question directly: "This is NOT an SDK, but a reference implementation of key concepts."

For Priya, that makes `agents` material to read and learn from. She can study how it works with the Claude API, but she should not treat it as a software development kit to depend on.